**An unfamiliar name on the timesheet**

Paying someone before their status is sorted out creates a tax and classification problem. A name that shows up on a timesheet without a matching hire record is either a new person nobody set up or an error, and ordinary-looking hours are not grounds for adding it to the run. Claude's instruction is to hold the name out and ask the owner whether it is a new worker or should be matched to an existing one. That instruction is part of payroll-prep, a skill in Anthropic's Small Business plugin.